**Isn't sending search results inline just a testing shortcut?**

*A reviewer rejected my design, saying production RAG on Claude's Messages API must retrieve through tools.*

Testing and development is one of four typical uses for placing `search_result` blocks (your citable content, with a source and title) straight into a user message. The other three are content that your own search infrastructure has pre-fetched, results cached from previous queries, and content from an external search service.

Returning results from a custom tool is the other method, suited to dynamic applications where tools fetch content at runtime. With citations enabled, Claude cites results from either route, and the two can be mixed in one conversation. Your reviewer would be right about Managed Agents, where these blocks are accepted only in tool results.